Priya, a C++ developer at a tutoring company, is adding Zoom meetings to a Windows desktop app. She keeps looking for a class to instantiate for each feature and cannot find one.

The partner-built Zoom plugin, a Claude plugin in Anthropic's knowledge-work-plugins GitHub repository, addresses this in its "Singleton Hierarchy: Navigation Guide". The guide explains that the Zoom Windows Meeting SDK uses a service locator pattern: a tree of singletons in which a developer moves from root services down to the specific feature. In the guide's words, "You don't construct objects; you traverse to them."

So Priya starts at a root service and walks down. To mute audio she goes from `IMeetingService` to `IMeetingAudioController`, and to create breakout rooms she goes from `IMeetingService` through `IMeetingBOController` to `IBOCreator`.